A staff engineer has confirmed that his library's licenses fit together and is ready to make the repository public. He asks what else could go wrong. The outbound check in the `/oss-review` skill of Anthropic's claude-for-legal ip-legal plugin, used before a team open-sources its own code, covers five more items.

It confirms that the LICENSE file is present and correct. It confirms that a NOTICE file is present and lists required attributions, for Apache-2.0 and others. It confirms that third-party license texts are bundled where required. It confirms that the repo history holds no proprietary or confidential code, no customer data and no embedded credentials, so old commits count as well as the latest files. Finally, it confirms trademark and brand policy for the project name, which is a separate question from the copyright license.